**Q: I've undone my test change in Keycloak and the config looks right, yet my self-hosted Claude Managed Agents tool call still logs `invalid_client`. What else could it be?**

Look at the clocks. When a call that should succeed gets an `answer` of `invalid_client` or `invalid_grant` in the session's deployment log, a time difference between machines can be the cause. For Keycloak to accept the deployment's workload authorization grants, the clock on Keycloak and the clocks on the deployment's servers must be less than 30 seconds apart.

This applies to calls that are meant to work. An `invalid_grant` is the expected result while you have deliberately changed the **Custom audience mapping** value as a test.